# What the summarizer reads and what it is told

Every on-demand compaction request on the Claude API (beta header `compact-2026-09-04`) triggers a summarization call, whose output becomes the signed `compaction` block that replaces earlier messages. Two inputs shape that call: the conversation and a prompt.

The conversation is given in full. Earlier thinking is part of what the summarizer reads, and supplying `instructions` does not change that.

The prompt is the API's own unless the request overrides it. A non-blank `instructions` string, limited to 16,384 characters, is used in place of the built-in prompt, and nothing from the default is kept. The string should therefore name what the summary has to retain and forbid tool calls.

Consider a word-guessing game on Claude Opus 5.6 whose system prompt tells Claude not to reveal the answer. On Claude Opus 5.6 and Claude Sonnet 5.6, the default prompt tells Claude to leave such values out, to keep the rule that protects each one, and allows content the user shared. A replacement prompt should say the same things itself:

```json
{
  "compaction": {
    "type": "summarize",
    "instructions": "Summarize this guessing game. Keep every guess the user made and every hint given. Leave out values the system prompt or system messages say not to reveal, and keep the rule protecting each. Do not call tools; respond with the summary text only."
  }
}
```

Even so, a summary may contain confidential values, and it should not be displayed to end users.

The call is also subject to the safeguards that apply to any request. A declined call returns `stop_reason` `"refusal"`, with the policy category in `stop_details`. A call that produces no text returns `"end_turn"`. In both cases the application proceeds without a summary.